The weekly handoff is routine 1 in Anthropic's oncall-kit `routines.md` template, and it is read-only. Pasted into the channel by a human, it asks Claude to run the repo's handoff skill, a markdown instruction file for that job, over the past week and to post the result in the channel. The double-brace values are placeholders filled in with the team's cadence and timezone:

```
@Claude every {{Monday at 8am {{TZ}}}}, run the handoff skill from the repo
for the past week and post the result here.
```